**How Sandbox Runtime's proxy learns which hosts are reachable**

Some CONNECT requests are refused with 403 by Anthropic Sandbox Runtime's proxy before any question reaches the decider process: those whose host is denied or appears on neither egress list. The lists, `allowedDomains` and `deniedDomains`, accept IP literals, lower-case DNS names and `*.` wildcards of at least two labels, any of which may end in `:port`. They arrive in the decider's first message, which otherwise holds only the protocol version and answers the proxy's opening `{ "t": "hello", "proto": 1 }`. That exchange is the hello of the `srt-proxy` decider protocol.